A sales representative spent most of his day away from his desk. He wanted to ask for a piece of work from his phone between meetings and find it done when he sat down at his laptop.

Dispatch was Anthropic's answer at the time. Anthropic released it as a Claude Cowork feature the week before it announced computer use in Claude Cowork and Claude Code, and by that announcement Dispatch was also available in Claude Code. It let a user hold one continuous conversation with Claude from either phone or desktop. The representative could assign a task on his phone, turn his attention to something else, and later open the finished work on his computer. Dispatch in Claude Cowork was later retired, according to Anthropic's update of December 11, 2026.